**Q: Under zero data retention, where does the advisor's plan end up? I'd like to look back at it next week when debugging my agent.**

You receive it in the API response, so save it on your side if you want it later. Under the advisor tool's zero data retention (ZDR) handling, the advisor model's output comes back in the response and nothing is stored server-side once that response is done. On the Messages API, the guidance arrives as an `advisor_tool_result` block, after which the executor model continues its task. One exception matters for this beta feature: ZDR restrictions still apply to Covered Models, such as Claude Opus 5.6, which require 30-day data retention unless your organization qualifies to use them with ZDR.